Tom, a solo founder building a scheduling app, registered an endpoint for his traces an hour ago. He wants to know whether anything has arrived yet, or whether deliveries are failing.

The Anthropic Terraform provider, in public beta, reports this through the `anthropic_beta_telemetry_destination` data source, which reads an OpenTelemetry destination. Its `delivery_health.traces` attribute holds the most recent results of span deliveries in three fields. `last_error` describes the most recent failed delivery and `last_error_at` gives its time; both are null until a delivery first fails. `last_success_at` is the time of the most recent successful delivery, or `null` if none has succeeded yet.

```hcl
data "anthropic_beta_telemetry_destination" "app" {
  destination_id = "tdst_..."
}

output "health" {
  value = data.anthropic_beta_telemetry_destination.app.delivery_health.traces
}
```

If all three are null, no delivery has succeeded or failed so far.